**Why the port in Claude Code's redirect URI is unpredictable**

Native apps bind an ephemeral port when they run, and Claude Code is a native OAuth client. Its `redirect_uri` therefore contains a port number that no authorization server can predict. A server for a Claude connector that validates this value against the Client ID Metadata Document (CIMD), where Claude's registration details and `redirect_uris` are published, handles this by disregarding the port on loopback IP addresses, for instance `http://127.0.0.1/…` or `http://[::1]/…`. The rule it follows is RFC 8252 section 7.3.